**Which Zoom app type needs a real user ID or email**

One type of Zoom app has to name the user explicitly in Zoom REST API user paths, with either a real `userId`, as in `GET /v2/users/abc123def`, or an email address, as in `GET /v2/users/john@example.com/meetings`. The shortcut keyword `me` is unsupported for it and must not appear in its paths. That app type is Server-to-Server OAuth, and the rule comes from the API Architecture reference in the Zoom Plugin for Claude.